A scrum master notices that his team, now working with AI agents, finishes planned work long before the two-week cycle ends, and he wonders what could replace the cycle. League, a healthcare company that uses Claude, moved from two-week sprints to what it calls micro-sprints, according to Anthropic's Claude Enterprise case study. In a micro-sprint, a pod of three or four people scopes the work, builds it and lands production-ready code behind a feature flag, all in a single sitting. League's CTO and co-founder Dan Galperin described the difference in scale: "What we would have called two weeks of scope, we now practice doing in three hours." Larger builds at League go to Swarm, its internal orchestration tool.